**Interview question with a model answer: making subagent fan-out the default on the Claude API**

*Question.* A user wants a Python agent on `claude-opus-5-6` to split every serious task among parallel subagents for the rest of a session, and to stop when told. How would you build it?

*Strong answer.* No request parameter does this, so I would build what Anthropic's example calls an orchestration mode. It has three parts: an effort level on each request, a mid-conversation system message saying that the mode is active (the model and platform must support such messages), and an orchestration tool whose description grants standing consent.

I would define one tool, Workflow, rather than one per state. Its description carries the opt-in rule and also the standing consent, under which the model authors and runs a workflow for each substantive task without asking. That consent lasts only while the mode is on. Once the exit notice, `MODE_EXIT`, is sent, the tool is opt-in per request again.

*Follow-up: what else goes in that description?* Granularity guidance, so that the fan-out is sized sensibly, and quality patterns that the model can reach for: a verification wave, a completeness critic and multiphase sequencing.

*Follow-up: what stops hundreds of agents from starting together?* Two limits with different jobs. `MAX_TOTAL_SUBTASKS = 200` bounds what one Workflow call may queue, and `MAX_CONCURRENT = 10` bounds how many subagents run at the same moment. Planning can be large while execution stays throttled. The PHP port runs sequentially and disregards the second limit.

*Follow-up: what is the drawback?* Cost. One request can open many subagent conversations, which multiplies token usage, so I would reserve the mode for work that earns it.